Closing a laptop in the middle of a long agent run and returning later leaves the client without the events from the interval. Opening another stream on that Claude Managed Agents session (beta) will not supply them, since streams begin with events emitted after opening. The event history supplies them instead. Connect the stream first, fetch the complete history next and note every event ID in it, and finally read live events while skipping IDs already noted. This combination reconnects without missing events.